Marco trains new analysts at a logistics firm and wants a one-glance reference matching each kind of need to a way of writing the request. The technique selection table in Anthropic's "Best practices for prompt engineering for 2026" (November 10, 2025) gives five pairings.

A specific output format calls for examples, prefilling (controlling the start of the response) or explicit format instructions. Step-by-step reasoning calls for extended thinking, the feature that automates structured reasoning and that the table lists for Claude 4.x, or chain of thought, where the prompt itself asks the model to think in steps. A complex multi-stage task calls for prompt chaining, in which each prompt's output feeds the next. Transparent reasoning calls for chain of thought with structured output, such as reasoning in `<thinking>` tags kept apart from the answer. Preventing hallucinations, meaning made-up information, calls for permission to say "I don't know."